# Decision guide: which skill in Google Tag Manager Skills by PaidSync.ai fits the job?

Google Tag Manager Skills by PaidSync.ai is a Claude marketplace plugin with six skills for Google Tag Manager containers, which hold tags, triggers and variables. The guidance below relies on PaidSync's descriptions of the skills.

**You want to know what is in the container.** Pick `gtm-container-audit`. It works on the container's export or on the live container, and it goes through every tag by vendor and type along with what each fires on. Paused tags, tags that have no trigger and duplicate base tags are among the things it covers.

**You want to remove what is no longer needed.** Pick `gtm-cleanup`. It finds what the container can do without and plans a safe cleanup. Items it looks for include paused tags, Universal Analytics tags, triggers and variables that nothing uses, unused built-in variables and duplicate tags. Both this skill and the audit deal with paused tags, but the cleanup skill is the one described as planning a cleanup.

**You want to add something new.** Pick `gtm-tag-build`, which plans a tag from end to end. It starts with the event the site must push and continues through the trigger, the data layer variables, the tag's settings and consent requirement, and a preview mode test.

**Your question is one of the other three.** The conversion tags check belongs to `gtm-conversion-tags-check`, the consent mode check to `gtm-consent-mode-check`, and publish review with rollback to `gtm-publish-review`.